Desktop extensions are supported in Claude Desktop, Anthropic's desktop app for Claude, and they can be used to deploy enterprise-grade MCP servers. MCP is an open standard, and an MCP server is a server built on it. The Claude Help Center groups its Claude Desktop articles into General and Desktop extensions; the second group includes "Deploying enterprise-grade MCP servers with desktop extensions," which covers this use.